**Briefing: the limits plan-payroll places on Claude**

The plan-payroll skill in Anthropic's Small Business plugin runs three steps: a cash check with cash-flow-snapshot, overdue-invoice reminders with invoice-chase, and preparation of the run with payroll-prep. Several of its rules restrict what Claude may do along the way.

Submitting payroll is reserved for the owner. The skill states, "The chain stages; the owner submits," and adds that this holds even when the owner asks Claude to go ahead. Reminders to customers are handled in a similar way and remain drafts until the owner approves sending them.

The cash check cannot be dropped. An owner who asks to "just run payroll" still gets Step 1, which the skill describes as thirty seconds of work and the reason the chain exists. The forecast from that step is then carried forward. Recomputing it inside Step 3 is forbidden, so that there is one set of cash numbers, from one place.

Anomalies, the problems that payroll-prep flags against individual people, such as a missing punch, are not reviewed in a batch. The requirement is one decision per person per issue.

Money that reminders are expected to bring in must not be promised as if it had landed. The instruction is "Projected is projected; label it."

Personal data has its own limit. Following the plugin's `shared/personal-data.md`, the skill tells Claude not to reproduce anyone's SSN, date of birth, home address or bank number anywhere in the chain's outputs.